Teams building on AWS have two routes to Anthropic's managed agent offering: Amazon Bedrock and Claude Platform on AWS. Teams on Google Cloud have Claude Models on Google Cloud (Anthropic managed), and the Claude API is the fourth option. All four routes carry beta status. The product is Claude Managed Agents, and `managed-agents-2026-04-01` is the string that serves as its beta header.